An engineer at a freight company builds a tool on the Claude API that summarizes shipping reports for the company's own dispatchers. A colleague suggests registering every dispatcher with Anthropic so that their traffic stays separate, and the engineer wonders whether that's expected.

The feature in question is user profiles, and whether an organization needs them depends on who the requests are for. User profiles let Anthropic distinguish the traffic of end customers, the customers who use Claude through a company's product or platform. If only the organization's own company uses Claude, it doesn't need user profiles. The dispatcher tool is that case.

The answer changes if the freight company later opens the tool to its customers. Their requests would arrive under the company's organization, so it would create a user profile for each customer and send that profile's ID on every request made for them.